Only 30,000 requests are in the job, yet a webinar platform's submission of full session transcripts to Claude for summarizing is refused. The developer counted requests and never measured bytes.

The Message Batches API, which processes Messages requests asynchronously, limits a batch to 100,000 requests or 256 MB in size, whichever is reached first. Long transcripts can hit the size limit well before the count limit. When the total request size exceeds 256 MB, the API might answer with a 413 `request_too_large` error.

The fix is to measure the total size while assembling requests and start a new batch before reaching 256 MB. Splitting by month or by channel works for this archive. Breaking a very large dataset into multiple batches is worth considering anyway, since smaller batches are easier to manage.